Claude Cookbook is a free, open library of practical guides and runnable examples for building with Claude. Each one is a complete, working build, written by Anthropic's Applied AI team and community contributors. The aim is to show exactly how something is done, end to end, in code that readers can run and adapt.